**Two checks for hand-written database connection strings**

Connection strings that you wrote for self-hosted Claude Managed Agents call for two checks when upgrading to 0.20.0. One concerns startup, since certain forms prevent the server from starting. The other concerns theft: a host pretending to be your database can capture the password. Leave the Compose stack's built-in string alone, and confirm that all other password-bearing strings contain `sslmode=verify-full` or `require_auth=scram-sha-256`. Choose the latter only when SCRAM authentication is supported by the database and by any pooler.